After a site redesign, the analyst at a dental clinic chain is asked to recommend next quarter's ad budget. He isn't sure bookings are still being counted properly, and he doesn't want to advise on bad data.

Conversion-tracking audits are one of the features of Adspirer Marketing Analytics & Attribution, a Claude marketplace plugin whose tools include `audit_conversion_tracking`. According to its listing, the audits verify that several things are firing and configured correctly: GA4 (Google Analytics), Google Tag Manager, the Meta Pixel and Conversions API, and each ad platform's conversion actions.

The listing says to run this check "before you make budget decisions on numbers that are wrong." For the analyst, the audit comes first and the recommendation second. Since the plugin is read-only, it can check the setup but cannot modify it.